# Limits on admin-provisioned skills in Claude for M365

Organizations that run the Claude Office add-ins (Claude for M365) through Amazon Bedrock, Google Cloud Vertex AI, Microsoft Foundry or an LLM gateway can distribute skills from a bootstrap endpoint, the configuration service set with `bootstrap_url`. Its response can carry a `skills` array, and the add-in applies fixed limits to every response.

**Count.** The add-in keeps the first 200 skill names in array order. The number can't be changed by any setting, and neither uploaded nor built-in skills use it up. Order is therefore priority: the most important skills belong at the top.

**Duplicates.** One name yields one skill. When a name repeats, the last entry with that name wins, and it takes the position of the first.

**Overflow.** With more than 200 different names, users see a note above the Skills list that gives the organization's total and says that Claude can use only 200. The add-in also sends the warning log record `Bootstrap skill count exceeds cap — truncating` to the OpenTelemetry collector at `{your_url}/v1/logs`. Its `count` is the number of different names and its `cap` is 200. The record might not arrive for the call that sets up a new connection.

**Downloads.** A skill `url` needs HTTPS, no redirects, and CORS for `https://pivot.claude.ai`. Each download gets 15 seconds, waiting time for a connection included. Up to 20 files download at once, so long lists belong on HTTP/2; over HTTP/1.1 a browser opens about six connections per host and the rest wait.

**Call time.** A bootstrap call has 10 seconds in total for the Microsoft Entra token, when one is used, and the response. The call that sets up a new connection, for example at first use or after a sign-out, is exempt. Exceeding the limit at load on an existing connection leaves the add-in without admin-provisioned skills until a later call succeeds.